A junior developer's Zoom meeting page shows the same vague "something went wrong" alert whenever any small-group action fails, and teaching assistants using it can't tell what happened. He wants one function that picks a useful message.

The Zoom plugin's breakout-rooms reference (anthropics/knowledge-work-plugins) shows a two-step pattern for Zoom Web SDK breakout-room errors. It switches on `error.method`, which names the call that failed, and then tests `error.errorMessage` with `includes()` to decide which message to show:

```javascript
function handleBreakoutError(error) {
  switch (error.method) {
    case 'createBreakoutRoom':
      if (error.errorMessage.includes('not support')) {
        alert('Breakout rooms not enabled for this meeting');
      }
      break;
    case 'assignUserToBreakoutRoom':
      if (error.errorMessage.includes('not host')) {
        alert('Only host/co-host can assign participants');
      }
      break;
  }
}
```

The method narrows the failure to one operation, and the substring check identifies the cause within it, so each alert describes a specific problem.